Direct tool calls are unavailable to an agent whose Claude Managed Agents session has async tools turned on (beta, select models). That restriction covers built-in tools, MCP tools and custom tools alike. The agent still uses all three kinds, and their calls can run while it moves on to other things. It reaches them by writing short code that calls the tools, and Anthropic's servers execute that code. These pieces of code are known as scripts.